The Health Insurance Portability and Accountability Act (HIPAA) is cited in Section 8.2 of the clinical trial protocol template in the anthropics/healthcare clinical-trial-protocol skill. The condition is that an individual's medical chart, or results of diagnostic tests from regular medical care, will be used for screening or trial data collection. In that case HIPAA rules, other relevant federal or state laws, and local institutional requirements should be followed, as applicable. The protocol should also note which information is to be obtained through review of existing data.